A log-triage agent for a web hosting dashboard searches many files per incident. Watching the server, the developer notices that the agent's commands execute strictly one after another.

The `ant` CLI worker for self-hosted Claude Managed Agents (beta) behaves this way by default. Its `--max-concurrent-calls` flag sets how many tool calls of a session can run at the same time, and the default is `1`. With a higher value, calls run concurrently under the same rules as in the SDK:

```bash
ant beta:worker poll --max-concurrent-calls 4
```

To remove the limit altogether, set the flag to `-1`. One condition applies to where it goes: if `ant beta:worker poll` hands work to an `--on-work` script, it ignores this flag, and the value belongs on the `ant beta:worker run` command that the script starts.